Placeholder substitution scripts have piled up in a subtitle-translation service, where each Claude Managed Agents definition needs the identifier of another resource that does not exist yet.

Files synced with `ant apply` (the `ant` CLI, 2.18.0 or later) make those scripts unnecessary, because resources refer to each other by path. Each path is relative to the file that contains it:

```yaml
# frontmatter of deployments/nightly.md
agent: ../agents/summarizer.md
environment_id: ../environments/cloud.yaml
```

An agent names a skill the same way, with `skills: [../skills/pr-summary]`. `ant apply` applies the referenced files in dependency order and fills in the IDs.

A resource that these files do not manage is written as its ID instead, such as `agent_01...` or `env_01...`, and any other value is sent as written. A deployment's `vault_ids` is the exception to paths, since it takes only `vlt_...` IDs.